**Which of the current Claude models think on every request? I'm comparing Fable 5.2, Opus 5.6, Sonnet 5.6 and Haiku 5.5.**

All four use adaptive thinking, the mode in which the model chooses how much to think and the effort parameter steers that choice. Three of them are marked "Adaptive (always on)": Claude Fable 5.2, Claude Opus 5.6, and Claude Sonnet 5.6. On Claude Fable 5.2, for instance, thinking can't be disabled, and effort is how you adjust its depth.

Claude Haiku 5.5 stands apart. Its thinking mode is given simply as "Adaptive," with no "always on" qualifier attached, so don't assume the always-on description of the other three carries over to it.